**What the Claude Desktop `.deb` sets up on Linux**

The Claude Desktop `.deb`, the package file for the Claude desktop app's Linux beta, does more than install the app. It places Anthropic's signing key at `/usr/share/keyrings/claude-desktop-archive-keyring.asc`. It also registers Anthropic's apt repository, unless registration was turned off with the `CLAUDE_DESKTOP_ADD_REPO` setting. Once the repository is registered, future versions of the app arrive with the system's regular package updates.